**Putting `cache_control` on a tool result**

*One of my tools returns a big product catalogue, and I want prompt caching to cover it. But the Claude SDK tool runner builds the tool result for me, so I assume it's out of my hands?*

It is still within reach. The tool runner, a beta SDK helper that runs your tool functions and feeds their results to Claude, allows you to mutate a tool result before it goes back. Adding `cache_control` for prompt caching is one use of this, so you can mark the catalogue result at that point. Transforming the output is another use, for instance reshaping what the tool returned. Result modification is an SDK helper feature and not a separate API parameter, and it requires no hand-written loop.